**Which tool name do I allow so my agent can list GitHub issues?**

*I've registered the GitHub MCP server as `github` in the Claude Agent SDK and only want issue listing permitted.*

Use `mcp__github__list_issues`. The option that holds it is spelled differently in the two SDK languages. In TypeScript it is `allowedTools`:

```typescript
allowedTools: ["mcp__github__list_issues"]
```

In Python it is `allowed_tools`, an argument of `ClaudeAgentOptions`:

```python
allowed_tools=["mcp__github__list_issues"]
```

The `github` part matches the name under which you configured the server in `mcpServers` (TypeScript) or `mcp_servers` (Python). With that entry in place and a personal access token that can read the repository, a prompt such as "List the 3 most recent issues in anthropics/claude-code" can use the tool.